**My sandboxed Bash commands in Claude Code used to run silently, and now they prompt. Did I break my config?**

Probably not. Claude Code 2.1.325 changed the default, so Bash commands that run inside the sandbox now go through the normal permission flow like any other command. To get the old behavior back, where sandboxed commands run without prompts, set `sandbox.autoAllowBashIfSandboxed: true`.

There is one extra condition for organizations. If your managed settings are what turn the sandbox on, the setting has to be placed in your highest-ranking managed source for commands to keep running without prompts.